**The `tools` array with multiple definitions (Claude API)**

The `tools` array lists the capabilities a Claude agent can call, and it accepts more than one definition. Each entry has a `name`, a `description`, and an `input_schema`. Placing `list_calendar_events` beside `create_calendar_event` lets `claude-opus-5-6` check the existing schedule before it creates an event that avoids conflicts. The listing tool takes one required `date` string with format `date`. This Python definition for the Anthropic SDK shows both tools.

```python
tools = [
    {
        "name": "create_calendar_event",
        "description": "Create a calendar event with attendees and optional recurrence.",
        "input_schema": {
            "type": "object",
            "properties": {
                "title": {"type": "string"},
                "start": {"type": "string", "format": "date-time"},
                "end": {"type": "string", "format": "date-time"},
                "attendees": {
                    "type": "array",
                    "items": {"type": "string", "format": "email"},
                },
                "recurrence": {
                    "type": "object",
                    "properties": {
                        "frequency": {"enum": ["daily", "weekly", "monthly"]},
                        "count": {"type": "integer", "minimum": 1},
                    },
                },
            },
            "required": ["title", "start", "end"],
        },
    },
    {
        "name": "list_calendar_events",
        "description": "List all calendar events on a given date.",
        "input_schema": {
            "type": "object",
            "properties": {
                "date": {"type": "string", "format": "date"},
            },
            "required": ["date"],
        },
    },
]
```